Task time for a Claude API application, meaning wall-clock time per task, breaks down approximately like this:

> task time = calls × time to first token + output tokens ÷ output speed + everything else

The first term multiplies the number of calls by the delay before each response starts. The second divides the tokens produced, thinking included, by the rate in tokens per second. The third covers what happens outside the model. The result is an approximation.